Lena maintains internal tooling at a logistics firm. The Claude Code plugin she ships loads cleanly, yet its automatic step never happens, and she has spent an hour rereading its configuration for typos.

Before inspecting the definition of a hook, the command a plugin runs on a Claude Code event, she should check for a name clash. The first step for a hook that loads without error but never fires is to run `/plugin` in the session and open the plugin's details. A note there may begin:

```text
Its hooks.json hooks do not run
```

That note means another enabled plugin with the same name registered its hooks instead of hers. If no such note appears, Lena moves on to checking the hook's definition and watching it run in the debug log.